**`CLAUDE_CODE_ENABLE_DEPRECATED_ADVISOR` in cloud sessions**

For Claude Code cloud sessions, `CLAUDE_CODE_ENABLE_DEPRECATED_ADVISOR` goes into the cloud environment's variables. It keeps the deprecated advisor, a second model that Claude consults during a task, available after the January 2027 shutoff. Add it with the value `1` and then start a new session:

```
CLAUDE_CODE_ENABLE_DEPRECATED_ADVISOR=1
```

If the environment is a shared environment, ask an Owner of the organization to add it. The variable needs Claude Code v2.1.353 or later.